To find out which build of the Claude for M365 add-in produced a span or log record in your own OpenTelemetry collector, read the build commit in the `git.sha` resource attribute. The version attribute does not help here, because `service.version` is fixed at `1.0.0`. To pick out the add-in's data, look for the value `office-agent`, which the add-in sets in `service.name`. All three attributes appear on every span and log record that Claude for Excel, PowerPoint, Word, and Outlook send to the collector, on Claude Enterprise and on direct-provider deployments.